# Control blocks in remote session transcripts

The Compliance API returns a remote session's transcript from `GET /v1/compliance/apps/sessions/remote/{claude_remote_session_id}/messages`. Each message holds content blocks, and one kind of block, marked `type: "control"`, records a control event. Examples are a request for permission to call a tool, the answer to that request, and a request concerning a tool call on the user's own computer. Such a block holds identifiers and decisions only. The tool's input and output are not part of it.

The `subtype` field names the event:

- `permission_request` asks for permission to call a tool.
- `permission_response` answers such a request.
- `remote_tool_call` means the server sent the user's computer a request to make a tool call, to decline it, or to say what became of it.
- `remote_tool_result` means the server refused a request of that kind.

One call can produce several `remote_tool_call` and `remote_tool_result` events, and none of them shows whether the computer ran the call.

Three identifiers tie events together. `request_id` is shared by a request and its answers. `tool_use_id` points to the `tool_use` block concerned, although that block may not be returned. `tool_name` names the tool, and on a `remote_tool_call` it is the name used on the computer, which can differ from the `name` in the `tool_use` block. Each of the three is null when not known or withheld. `replay` is true on a copy of an earlier event and null otherwise or when not known. `truncated` exists because every content block has it, and on a control block it is always false.

The listed values are not final. More may be added to `subtype`, `decided_by`, `scope`, `reason`, `approval_basis`, `caller_permission_mode` and `code`. A block with an unlisted `subtype` can have further fields, and a client should keep it rather than treat it as an error.